**Q: My understanding is that a host in the Zoom Video SDK for Web can only switch chat fully on or fully off, so my UI needs just two states. Is that so?**

There is a third state. The host can disable chat or limit it to public messages only, so an app should check chat privileges. The React `Chat` example in the partner-built Zoom plugin (anthropics/knowledge-work-plugins) handles both restrictions. Under `ChatPrivilege.NoOne` it disables the text input, the Send button and the receiver dropdown, and shows "Chat has been disabled by the host". Under `ChatPrivilege.EveryonePublicly`, which allows sending to everyone but not privately, it disables the receiver dropdown.

```typescript
const isDisabled = privilege === ChatPrivilege.NoOne;

// receiver <select>
disabled={isDisabled || privilege === ChatPrivilege.EveryonePublicly}
// text <input>
disabled={isDisabled}
// Send <button>
disabled={isDisabled || !inputValue.trim()}
```